**Runbook entry: one thinking-off setting across several clouds**

An operations team that serves Claude through more than one provider needs to know whether its thinking-off setting must change from platform to platform. Thinking is Claude's reasoning before an answer, and a Messages API request turns it off through `thinking.type`. For the three models in step 3, the value follows the model and is the same everywhere.

**1. Confirm the platform.** The feature is stable on the Claude API, Amazon Bedrock, Amazon Bedrock (bedrock-runtime), Claude Platform on AWS, Claude Models on Google Cloud (both Anthropic managed and Google managed) and Microsoft Foundry.

**2. Confirm the model.** The supported models are:

- Opus: Claude Opus 5, Opus 4.8, Opus 4.7, Opus 4.6 and `claude-opus-4-5-20251101`
- Sonnet: Claude Sonnet 5.5, Sonnet 5 and Sonnet 4.6
- Haiku: Claude Haiku 5.5 and `claude-haiku-4-5-20251001`

**3. Pick the value.**

| Model | ID | `thinking.type` | Effort allowed |
| --- | --- | --- | --- |
| Claude Sonnet 5.5 | `claude-sonnet-5-5` | `"between_tools"` | `high` or lower |
| Claude Haiku 5.5 | `claude-haiku-5-5` | `"disabled"` | `high` or lower |
| Claude Opus 5 | `claude-opus-5` | `"disabled"` | `high` or lower |

For any other model, read `capabilities.thinking.types` from the Models API before sending a request. A value whose `supported` is `false` returns a 400 error.

**4. Expect thinking blocks from Claude Sonnet 5.5.** Its setting removes up-front thinking, yet progress updates still come back as thinking blocks, so their presence is not a sign of a platform fault.

**5. Note the data retention status.** Turning off thinking is eligible for zero data retention (ZDR). Restrictions apply to Covered Models.